**Finding a bad MCP server entry without loading the plugin**

When Claude Code drops a plugin's MCP server because its `.mcp.json` entry fails the schema, you can locate the faulty entry from your shell with no need to load the plugin. Run `claude plugin validate` on the plugin directory, and the entry comes back as an error. Use Claude Code v2.1.281 or later for this, since the command left `.mcp.json` unchecked in versions before that.